# Welcome note: your first day with a Claude Developer API key

Hi Tomás,

Before you write any code against the Claude API, here is how our team handles Developer API keys, the Console-created secrets that accompany each request.

When you create your key, choose an expiration. It caps how long the key remains usable if it ever gets out, and it can't be changed later. IP allowlisting, a beta feature, covers the other side of the problem by narrowing where a leaked key works.

Put the key in the secrets manager and rotate it on a schedule. It never goes into a commit, into code that ships to a client, or into a prompt. Our Python services hand the loaded value to the SDK:

```python
client = Anthropic(api_key=key_from_your_secrets_manager)
```

For experiments in your shell, set `ANTHROPIC_API_KEY`. Both the SDK and the CLI take the key from that variable, so a bare `Anthropic()` call in Python finds it.

The same variable makes most of Anthropic's published samples run. SDK samples, CLI samples and cURL samples that send `x-api-key` all read it. The cURL samples written for CLI sign-in are the exception and need one header swapped:

```
Before: Authorization: Bearer $(ant auth print-credentials --access-token)
After:  Authorization: Bearer $ANTHROPIC_API_KEY
```

Check your key's scope too. If it covers the whole organization rather than one workspace, each Claude API sample also has to name a workspace in the `anthropic-workspace-id` header.

Should you suspect at any point that the key has leaked, disable or delete it on the API keys page in the Claude Console (`platform.claude.com/keys/api-keys`).